# A conversation about chart questions without a container

Two developers are building a tool in which Claude Fable 5.1 answers questions about crowded quarterly sales charts.

**Priya:** The answers skip small details, such as the values on the secondary axis. What are we missing?

**Tom:** We show the chart once and ask for an answer. With complicated visuals like dense charts, Claude Fable 5.1 is at its strongest when it can iterate, meaning analyze, crop in, and visually confirm what it saw.

**Priya:** The full version of that is running it as an agent with a container holding the raw images, right? We don't have the capacity to operate containers for this project.

**Tom:** The container setup is what gives the full benefit. When it's too much overhead, though, an image-cropping tool on its own still helps.

**Priya:** What exactly does that tool do?

**Tom:** The model picks a region of the image, and the tool sends that region back cropped and enlarged. For your secondary axis, Claude Fable 5.1 would ask for the right-hand edge of the chart and examine the numbers in more depth. It also scales test-time compute with image tokens. Test-time compute is the computation used while answering a request.

**Priya:** Do we have to design the tool definition ourselves?

**Tom:** No. The crop tool recipe in the Claude cookbook has a working definition: https://platform.claude.com/cookbook/multimodal-crop-tool. We can begin from that.

**Priya:** So we ship the crop tool now, knowing it's the lighter option, and revisit the container if we want everything the model can do on these charts.